A `tool_result` block for a connector result saved to a file has a recognizable layout in Compliance API remote session transcripts (Claude Enterprise only). It contains the file's path and a short preview, then ends with one or more `text` entries. Each entry opens with the line `[Text from file <path>]` and continues with saved text. Claude handles connector text this way in some organizations. The entries can be absent, for example when the result was too long to show in the conversation.